`pip install anthropic` adds the Anthropic SDK to a Python project. That SDK is the library used to create agents, environments and sessions in Claude Managed Agents, which is in beta. Four other languages also install it with one command:

| Language | Command |
| --- | --- |
| Python | `pip install anthropic` |
| TypeScript | `npm install @anthropic-ai/sdk` |
| Go | `go get github.com/anthropics/anthropic-sdk-go/v2` |
| C# | `dotnet add package Anthropic` |
| Ruby | `bundle add anthropic` |

The Go module path ends in `/v2`, and the C# package name starts with a capital letter.